A developer using a Claude 4.5 model on the Claude API can reach the most recent dated snapshot of that minor version without typing its date. The tradeoff is that the short name is not covered by the pinned-version guarantee, under which a model ID such as `claude-haiku-4-5-20251001` keeps the same underlying model for its lifetime. These short names are called aliases, and `claude-haiku-4-5` is an example.